**Design note: a team priority tracker built as a Claude artifact**

*Goal.* The team already has a planning doc in Claude and wants a checklist of its priorities. The tracker will be an artifact, an item that Claude builds from a chat. What the owner can make and share depends on the owner's plan.

*Origin.* Claude can create additional artifacts from the same conversation, so the owner asks for the tracker in the chat that produced the doc. The request is to build a tracker from the doc, with a checkbox for each priority.

*Shared state.* Everyone has to see one list. The request therefore includes this sentence: "Make sure the check marks update and save so the whole team sees the same list, even after closing."

*Later changes.* The first request does not have to cover everything, because the owner can continue to change the tracker and how it works through chat. One planned follow-up is: "Add color-coded status labels to any task that's slipping or overdue."

*Who does what.* Teammates who own tasks will be contributors. That role allows a person to check off tasks or enter information without being able to change the tracker itself.

*Handling feedback.* When a teammate leaves a comment, the owner asks Claude to make the update right from the comments. Two kinds of request are expected. For a content request, Claude changes the content. For a request about things like styling, Claude can adjust the look and leave the actual content and statuses untouched.